THIRD_PARTY_NOTICES.md, the attribution file in Anthropic's GitHub repository anthropics/skills, lists 27 fonts under the SIL Open Font License v1.1. In the file's alphabetical order they are Arsenal SC, Big Shoulders, Boldonse, Bricolage Grotesque, Crimson Pro, DM Mono, Erica One, Geist Mono, Gloock, IBM Plex Mono, Instrument Sans, Italiana, JetBrains Mono, Jura, Libre Baskerville, Lora, National Park, Nothing You Could Do, Outfit, Pixelify Sans, Poiret One, Red Hat Mono, Silkscreen, Smooch Sans, Tektur, Work Sans and Young Serif. Each entry carries its own copyright notice.